Many people at a wind farm operator can write agents, and the platform engineer wants control over which MCP servers ever receive an agent's signed identity. In self-hosted Claude Managed Agents, that control is the `urls` list under each audience in the server's `agent_identity` settings:

```yaml
agent_identity:
  issuer: https://agents.example.com
  key_file: /run/cma-server/agent-identity/signing-key.pem
  direct:
    audiences:
      - audience: https://mcp-gateway.example.com
        urls:
          - https://mcp-gateway.example.com
```

An `audience` names one receiver. Its `urls` are the URL prefixes of the MCP servers that can receive an agent token for it, which limits where the server sends one.

The limit matters because whoever holds a token can act as the agent at its audience until the token expires. The engineer should list only MCP servers whose operator the company trusts.